Researchers at an oceanography institute do all their analysis in Python, while the internal Q&A tool they use for coding questions runs on a TypeScript server. They are tired of ending every question with "in Python, please."

A system prompt solves this on the Claude API. It is a standing instruction that sets Claude's role, and in the TypeScript SDK it is passed as a string in the top-level `system` field of `client.messages.create`, next to `model`, `max_tokens` and `messages`:

```typescript
const response = await client.messages.create({
  model: "claude-opus-5-6",
  max_tokens: 16000,
  system:
    "You are a helpful coding assistant. Always provide examples in Python.",
  messages: [{ role: "user", content: "How do I read a JSON file?" }],
});
```

The role and the language preference sit in `system`, and `messages` carries only what the researcher typed. The server includes the same `system` string in each request that it sends.